`tool_addition` and `tool_removal` blocks, which announce tool changes inside an appended `role: "system"` message under Claude API beta `mid-conversation-tool-changes-2026-07-01`, must come after a user message, for instance the turn that carries `tool_result` blocks. One position is easy to get wrong. Directly after a paused assistant turn ending in a server-tool result, the API accepts a system message that contains only text, but it returns a 400 for one that contains a tool change. The remedy is to resume the paused turn before sending the change.